For a market research firm, Hannah sends Claude on Amazon Bedrock one long interview transcript followed by an instruction that changes each time, such as focusing on pricing or on complaints. She wants the transcript's processing reused while the instruction stays free to vary.

Prompt caching handles this through the position of the cache point, the part written `{"cachePoint": {"type": "default"}}`. Work done for everything before the cache point is cached. Anything after it is not stored, and Claude processes it normally on every request.

So the stable transcript goes first and the changing instruction goes last, as in this Python message:

```python
user_message = {
  "role": "user",
  "content": [
    {"text": transcript},
    {"cachePoint": {"type": "default"}},
    {"text": "Focus on pricing"}
  ]
}
```

On a follow-up request with the identical transcript, Claude reads that work from the cache and processes only the instruction after the cache point.